**One session, one chosen level**

Controlling how much effort a single Claude Managed Agents session uses, while also overriding its model, takes two steps. First, pick a level that the target model supports, because an unsupported one produces a 400 error. Second, state the level alongside the model ID, since the value stored on the agent is not carried into an overridden session. The place for it is the `effort` key of the override's `model` object, as in `{"id": "claude-opus-5-6", "effort": "high"}`.